Seven items must each be engaged before Claude moves on to drafting a demand letter under the claude-for-legal litigation-legal plugin's workflow. They are the privilege filter, admission risk, accord-and-satisfaction, posture under FRE 408 (the settlement-communication rule in federal forums), a waiver scan, tone and factual accuracy. Together they make up the pre-draft gate, step 4 of the demand-draft skill.